**Annotated code: a Python router with prompt caching for Claude Opus and Haiku**

This module checks a model ID, sends a Messages API request with automatic prompt caching, and looks up the price of a cache hit (a read of an already cached prompt prefix).

```python
import anthropic

CACHING_MODELS = {
    "claude-fable-5-2", "claude-mythos-5-2", "claude-fable-5-1",
    "claude-mythos-5-1", "claude-fable-5", "claude-mythos-5",
    "claude-mythos-preview", "claude-opus-5-6", "claude-opus-5-5",
    "claude-opus-5", "claude-sonnet-5-6", "claude-sonnet-5-5",
    "claude-sonnet-5", "claude-haiku-5-5", "claude-haiku-4-5-20251001",
    "claude-opus-4-8", "claude-opus-4-7", "claude-opus-4-6",
    "claude-sonnet-4-6", "claude-opus-4-5-20251101",
}

client = anthropic.Anthropic()

def ask(model, system, messages):
    assert model in CACHING_MODELS
    return client.messages.create(
        model=model,
        max_tokens=1024,
        cache_control={"type": "ephemeral"},
        system=system,
        messages=messages,
    )

def haiku_5_5_hit_price(prompt_tokens):
    return 0.01 if prompt_tokens <= 100_000 else 0.05  # $ per MTok
```

**The set.** It holds the twenty IDs listed as supporting prompt caching. Claude Haiku 4.5 and Claude Opus 4.5 carry date suffixes, which must be typed in full to match.

**The call.** In the Anthropic Python SDK, `cache_control` goes directly on `client.messages.create(...)`. The breakpoint that ends the cached prefix falls on the last cacheable block and shifts forward as `messages` lengthens. Later requests with an identical prefix reuse the cache automatically.

**Haiku prices.** Claude Haiku 5.5 needs a function because its rates split at a prompt length of 100,000 tokens. Write prices split as well: $0.125 or $0.625 per MTok for 5 minutes, and $0.20 or $1 for 1 hour. Claude Haiku 4.5 can use constants of $1 input, $1.25 and $2 writes, $0.10 hits and $5 output.

**Opus prices.** Two constant groups suffice. Claude Opus 5.6 and 5.5 charge $4 input, $5 for 5-minute writes, $8 for 1-hour writes, $0.20 for hits and $20 output. Claude Opus 5, 4.8, 4.7, 4.6 and 4.5 charge $5, $6.25, $10, $0.50 and $25.